**Q: Newcomer question: how do MCP groups actually decide things? Does everything go to a vote?**

Voting is the second step. A Model Context Protocol (MCP) working group makes binding decisions within its scope through three steps, and each one is attempted before the next. It starts with lazy consensus, where a proposal passes if nobody blocks it by a deadline. The next step is a formal vote. If the vote fails to resolve the matter, the group's Lead escalates to Core Maintainers.

Interest groups work differently. They operate by rough consensus, and their output is non-binding. An interest group that has adopted the WG Member tier (the level for sustained contributors with demonstrated expertise) may use the same three steps for its internal decisions.